**After updating Claude Code I ran `/add-dir` on another project, and it asked whether I trust the folder. Did I misconfigure something?**

Nothing is misconfigured. Starting with Claude Code v2.1.326, adding a folder that your workspace trust doesn't already cover triggers a trust prompt first. This applies in interactive terminal sessions, and it covers both ways of adding a directory there: the `/add-dir` command inside a session and `claude --add-dir` at launch. The condition that matters is whether the folder falls under your existing workspace trust. The project you added evidently didn't, so Claude Code asked you to trust it before adding it to the directories Claude can work in.